**Which function displays the room, the hold timer or the pacing in ACME Tickets**

Three displays are specific to the entertainment demo of anthropics/commerce-agents, and each has its own function. For per-tier sell-through measured against the comparable baseline, with hold buckets and waitlist depth, the function is `present_event_pacing`. For the lines being held and their countdown, it is `present_hold`. For the tiers of the room with their live counts and prices, it is `present_venue_map`.